"We always test by joining as an ordinary attendee. What are we missing?" asked Marek, the release manager for an events company whose Mac app embeds Zoom sessions, including webinars.

One answer comes from the macOS Meeting SDK versioning and compatibility reference in the Zoom plugin for Claude, a partner-built plugin published in Anthropic's knowledge-work-plugins repository. Among its compatibility practices, it recommends maintaining a release checklist for host-only and webinar-specific flows. Host-only flows are the ones available only to the meeting's host, and webinar-specific flows are the ones particular to webinars.

Marek can act on this by writing down every host-only flow and every webinar-specific flow that his app supports, keeping that list current, and going through it for each release of the app.